Running commands, changing a project, looking into customer databases and deploying applications are four actions ruled out for one set of Claude tools that deal with Convex. What these tools produce is instructions and reference material, such as setup steps or scaling advice on indexes and pagination. That boundary applies to every tool in the Convex connector listed in the Claude marketplace on claude.com.